An educator might wonder whether becoming fluent with AI takes the place of knowing a subject deeply. Claude Academy's answer is that it does not: expertise in a discipline's values, methods, and ways of thinking is amplified by AI Fluency, not replaced by it. That conclusion is listed as a key takeaway of "AI's impact and your discipline", one of the lessons in the course on teaching AI Fluency.